**Validating commands and linting edits in one Claude Code subagent**

One Claude Code subagent can both check shell commands before they execute and lint files after they are edited. The first job goes to `./scripts/validate-command.sh`, matched to the Bash tool, and the second to `./scripts/run-linter.sh`, matched to Edit or Write. Each script is listed under its own event, `PreToolUse` or `PostToolUse`, in the `hooks` block of the subagent's frontmatter. On macOS and Linux, make both scripts executable.

```yaml
hooks:
  PreToolUse:
    - matcher: "Bash"
      hooks:
        - type: command
          command: "./scripts/validate-command.sh"
  PostToolUse:
    - matcher: "Edit|Write"
      hooks:
        - type: command
          command: "./scripts/run-linter.sh"
```